**What do message threads actually buy me? Skeptical that it's more than a few saved bytes.**

Smaller requests are one gain, and latency is the other. In an ordinary Claude Messages API exchange, each turn uploads the entire conversation, and the API validates and tokenizes every part of it once more. That repeated work grows along with the history. A message thread, a beta feature (header `message-threads-2026-08-12`) that briefly keeps the conversation on the server, confines most of that work to the newest turn. As a result, time to first token, the wait until the response starts, stays lower and steadier while the conversation lengthens. Long agent loops benefit the most.